One read-only scope spans plugin data, the User management read endpoints and the Compliance API read endpoints for a Claude Enterprise organization. With it, a security-audit tool can list plugins, inspect their versions and download their archives through the Plugins API, since all of that API's `GET` endpoints are covered. The tool cannot change anything, and it cannot run marketplace validation. The scope with this profile is `read:org_audit`.